**Thinking-block carryover between Claude Sonnet 5.6 and Claude Opus 5.6**

Thinking-block carryover determines whether a conversation keeps its reasoning when it changes models. Between Claude Sonnet 5.6 and Claude Opus 5.6 it runs one way:

* Claude Sonnet 5.6 to Claude Opus 5.6: the blocks carry over.
* Claude Opus 5.6 to Claude Sonnet 5.6: the conversation doesn't keep its reasoning.

Claude Opus 5.6 is also the only other model to which Claude Sonnet 5.6's blocks carry over. The API drops those blocks from requests to any other model.